A backend developer has stored a vendor's key for his agent to use, yet the session reports that the vendor's server can't be reached with that key.

What he sees in Claude Managed Agents is a `session.error` of type `credential_host_unreachable_error`. The road trip planner quickstart (anthropics/claude-quickstarts) explains it as a mismatch between two settings. A vault credential, which lets the agent authenticate with a key it never holds, allows a host that the environment's networking does not allow.

The credential and the environment each have an `allowed_hosts` list, and both lists must name the vendor host. In the road trip planner, the environment's networking is limited to `developer.nps.gov` and `api.windy.com`, the hosts of its two vendors. He compares the two lists and adds the vendor host where it is missing.